Artifact presence, the Claude Team and Enterprise setting that shows who else in the organization has an artifact open, switches off on two timelines. New page loads reflect the change right away. Tabs that were already open when an Owner turned the setting off pick up the change within an hour.